# Test plan: the event loop of a Claude Managed Agents client

This plan covers the loop that reads the event stream of a Claude Managed Agents session (one run of a hosted agent). Each case feeds the loop one event and checks the reaction. `stop_reason` is the value on an idle event that says why the session stopped.

| Case | Event fed in | Expected reaction |
|---|---|---|
| 1 | `session.status_terminated` | Break |
| 2 | `session.status_idle`, `stop_reason` is `requires_action` | Keep reading |
| 3 | `session.status_idle`, terminal `stop_reason` | Break |
| 4 | `session.status_idle`, `stop_reason` is `budget_reached` | Break, but record the session as resumable |
| 5 | Tool-use event, `evaluated_permission` is `ask` | Send `user.tool_confirmation` |
| 6 | `agent.custom_tool_use` | Handle as a custom tool call |

**Cases 1 to 4** exercise the only two ways out of the loop: termination, or idleness for any reason apart from `requires_action`. Case 2 catches clients that quit on every idle event.

**Cases 3 and 4** look alike because both end the loop, yet they should be asserted separately. Once `requires_action` is excluded, a stop reason is either terminal or `budget_reached`, and the latter is not terminal. The test should fail if the client marks a budget-stopped session as finished. It should also fail if the client tries to revive that session by any route other than changing or removing the budget, as nothing else resumes it.

**Cases 5 and 6** confirm that both tool paths exist. Permission prompts and custom tool calls arrive as different events, and a client that implements just one of them is incomplete.